**Q: I've been treating `usage.requests` in the Claude analytics usage report as a count of HTTP calls, but it doesn't match what I expect on the rows where `product` is null. What am I missing?**

The field doesn't always count HTTP calls. In `GET /v1/organizations/analytics/usage`, the beta Get Token Usage By Dimension endpoint, `usage.requests` is normally the number of API requests in the row's scope. For sandbox or code-execution events it counts execution spans instead of HTTP requests, and those rows surface with `product: null`.

A null `product` alone doesn't prove a row is code execution: the field is null unless `product` is in `group_by[]`, and also for usage that can't be attributed to a known surface. The type of `requests` is number or null, so your code should handle a null value.